**`BetaToolUseBlock` in a programmatic tool calling loop**

`BetaToolUseBlock` is the Anthropic Python SDK type for a tool request in a beta messages response from the Claude API. Programmatic tool calling (PTC, beta `advanced-tool-use-2025-11-20`) lets code written by Claude call tools from the code execution environment, but the client application still runs those tools. In the Claude Cookbook PTC tutorial published November 24, 2025, the agent loop checks for the `tool_use` stop reason, reads each block's name, input and ID, and calls the matching local function through `tool_functions`, a lookup keyed by tool name.

```python
if response.stop_reason == "tool_use":
    for block in response.content:
        if isinstance(block, BetaToolUseBlock):
            tool_name = block.name
            tool_input = block.input
            tool_use_id = block.id
            result = tool_functions[tool_name](**tool_input)
```